**Something blocked a tool call in Claude Code. I have several plugins enabled, and I remember that these errors never say which plugin did it. Do I have to disable them one at a time?**

That was the behavior before v2.1.281, when the error didn't name the plugin. A hook that exits with code 2 blocks the action it ran for, such as a tool call or a prompt. From v2.1.281, when a plugin's hook blocks this way and its stderr is the blocking message, the error ends with `This hook comes from the <plugin> plugin.` Read that last sentence of the error to learn which plugin to disable or fix.